**"Executor" and "advisor": what do these words mean on Claude Platform?**

*A teammate keeps using both terms in design reviews and I've been nodding along.*

They are the two roles in the advisor tool, a beta feature of the Claude API (beta header `advisor-tool-2026-03-01`). The executor is a faster, lower-cost model that does the task. The advisor is a higher-intelligence model that the executor can consult in the middle of generating its response. When consulted, the advisor reads the conversation and produces strategic guidance, either a plan or a course correction. The executor then picks the task back up with that advice in hand. The advisor doesn't take over the work: it guides, and the executor carries on and returns the response to your application.